**I've set `cache_control` and I send what I'm sure is the same big system prompt every time, but `cache_read_input_tokens` is always 0. Is caching broken?**

More likely your prefix isn't as identical as it looks. Prompt caching in the Claude API is a prefix match, so a changed byte invalidates everything after it. When `response.usage.cache_read_input_tokens` stays at zero over repeated requests that should share a prefix, a silent invalidator is at work: something that alters the request without any obvious sign. In Python code, look for these usual suspects:

- `datetime.now()` inserted into the system prompt
- a UUID in the system prompt
- `json.dumps()` output that isn't sorted
- a tool set that varies from one request to the next

Fix whichever applies, repeat the request, and check the field again.